Rankings made by people can steer a pretrained language model toward behavior that is consistent with human preferences. Humans place two or more example texts in order, and a reinforcement learning process encourages the model to favor outputs resembling those nearer the top. This training technique, which Anthropic's Claude has been trained with, is called reinforcement learning from human feedback, or RLHF.